Every new hire on Luis's data team gets a zip file of his `.claude/` folder and a note on where to unpack it. He wants something he can hand over as one named, versioned unit, but he doesn't know which file to write first.

A Claude Code plugin is that unit, and converting an existing `.claude/` setup begins with the plugin's structure. From the project root, Luis creates the plugin directory alongside `.claude/`, with a `.claude-plugin/` folder inside it:

```bash
mkdir -p my-plugin/.claude-plugin
```

Next he writes the manifest, the JSON file that names the plugin, at `my-plugin/.claude-plugin/plugin.json`:

```json
{
  "name": "my-plugin",
  "description": "Migrated from standalone configuration",
  "version": "1.0.0"
}
```

With those in place, he can copy his commands, agents and skills into `my-plugin/` and move his hooks over.